# Review notes for a proxy that relays Claude's structured output streams

**Scope.** An internal proxy forwards streamed Messages API (`/v1/messages`) traffic to Claude. Callers use both kinds of structured outputs: JSON outputs, where a schema in `output_config.format` shapes the response, and strict tool use, where `strict: true` on a tool guarantees schema validation of tool names and inputs.

**Finding 1: the 20-second idle cutoff is too short.** The API fills a long pause with `ping` events, but consecutive pings can be 30 seconds apart. Raise the idle timeout above 30 seconds.

**Finding 2: the "stalled tool call" alert rests on a wrong assumption.** It fires when a strict tool's input does not trickle in. A strict tool input can be delivered one parameter at a time, or it can come all at once at the end of the call. Both patterns are normal.

**Finding 3: the chunk-size check should go.** Piece sizes might change. JSON outputs come one key and value at a time, and a long string usually flows word by word once its first 200 bytes have passed. Lists of strings or numbers, and strings constrained by `enum`, `const`, `format`, or `pattern`, can arrive whole.

**Finding 4: routing changes what callers see.** Structured outputs are available on every model through the Messages API on the Claude API, Amazon Bedrock, Amazon Bedrock (bedrock-runtime), Claude Platform on AWS, Claude Models on Google Cloud (Anthropic managed and Google managed), and Microsoft Foundry. Any of them is a valid route, but on Amazon Bedrock and on Claude Models on Google Cloud (Google managed) any long string can arrive all at once. Managed Agents does not offer structured outputs.